**Hooks still firing after a settings change**

*Q: I set `disableAllHooks` on a user's laptop an hour ago and also turned off the plugin, but its hook just ran in their open SSH session. Did the setting fail?*

A: Not necessarily. In Claude Desktop SSH remote sessions, changing `allowManagedHooksOnly` or `disableAllHooks` on a device, or `disableSideloadFlags` on a host, affects only sessions started afterward. Turning off or removing a plugin on the device works similarly: new sessions start without it, while a session that is already running can hold on to its hooks.

To be certain that the hooks of a running session have stopped, end that session's Claude Code engine on the host.